**Q: I administer our Claude apps gateway and need last quarter's spend broken down by team. Does the admin API report historical cost?**

A: It does as of Claude Code 2.1.317, which added a cost report to the Claude apps gateway admin API:

```
GET /v1/organizations/analytics/cost
```

The report reads past spend over a date range, either in total, per developer, per day or per IdP (identity provider) group. If your teams are IdP groups, the last option fits. That grouping uses a daily record of each developer's IdP groups, added in the same release. Gateways with `admin:` set make this record and keep it for `admin.identity_retention_days`.